**Our company has a parent Claude organization with several child organizations under it. Can I get one combined report of usage and spend?**

With Centralized Management, yes. Create an API key at the parent organization level with the `read:analytics` scope. That key can read usage and cost across the parent's child organizations in a single report. The report comes from the Usage and Cost Analytics API, which is in beta. Check the setup against these conditions: Centralized Management is in use, the key is created at the parent level, and it has the `read:analytics` scope.